**Architecture decision record: collecting chart images from agent sessions**

*Status:* accepted.

*Context.* Our reporting tool uses Claude Managed Agents (beta) to turn data into PNG charts. Some jobs run in Anthropic's cloud containers. Others run in a self-hosted sandbox, where the agent loop stays with Anthropic and tools execute in a container that we operate.

In a cloud session, two directories connect the agent to the host. Files API uploads appear read-only under `/mnt/session/uploads/`, and anything the agent writes under `/mnt/session/outputs/` is captured by the Files API automatically. The self-hosted sandbox lacks `/mnt/session/outputs/`, and its worker does not upload deliverables.

*Decision.* We keep one collector per sandbox type.

- **Cloud jobs:** the agent has `write` or `bash` enabled, since it needs one of them to create files, and it saves charts to `/mnt/session/outputs/`. We retrieve them through `files.list` filtered by `scope_id` (the session ID) and `files.download`.
- **Self-hosted jobs:** the agent's system prompt gives the full path of an output directory located under the working directory. Our own code gathers the charts from there.

*Rejected alternative.* We considered sending a follow-up `user.message` that asks the agent to `read` each file under `/mnt/session/outputs/` and return its contents as `agent.message` text. That technique is a stopgap for cases where an older SDK or an endpoint error blocks `scope_id` filtering. It handles text files only, which rules out PNG images, and it spends output tokens on each file body. It also names a directory that self-hosted jobs do not have.

*Consequences.* The two job types need different output instructions in their prompts.